A data analyst named Tomás uses npm 12 for nothing except Claude Code, and `claude` stopped launching with `Error: claude native binary not installed.` He wants a repair that he won't have to repeat after each update.

Claude Code's native installer suits him. The error appears because npm 12 skips the postinstall step, the script that puts Claude Code's binary in place, unless the npm config allows it. After a native install, updates don't go through npm, so the error doesn't come back.

The order is to install natively first and remove the npm copy second. In his bash shell, Tomás runs:

```bash
curl -fsSL https://claude.ai/install.sh | bash
```

He then uninstalls the `@anthropic-ai/claude-code` npm package.